Some structure predictors do a better job of scoring the target half of a binder–target complex when given a multiple-sequence alignment. The binder half never gets one, since it is always a designed sequence. The practical step is to prepare an a3m file for the target ahead of the session, made with the tools that belong to the predictor. Binder Gauntlet, a skill in the `anthropics/life-sciences` marketplace, treats this file as recommended and not required.